**Testing an iOS app without relaxing strict sandbox mode**

Suppose you want Claude to tap through a screen, enter text, and capture screenshots of your iOS app, but you also want strict sandbox mode and Bash sandboxing to stay on. In Claude Code Desktop for macOS (the iOS Simulator pane is a public beta), that combination makes Claude's simulator tools refuse building, running, and opening URLs, while tapping, typing, and screenshots remain possible. Split the work: start the app on a simulator from Xcode, and then direct Claude to interact with that simulator.